When a task is still running but can't get to files on the user's computer, check whether the Claude Desktop app is open on that machine. Local file access in a Claude Cowork cloud session goes through the desktop app and works only while the app is open. Even then, Claude reads and writes only in connected folders and stays within the permissions that the user has already set.